**Runbook: what a `404` or `400` means around organization webhooks**

Organization webhooks are a Claude API beta that sends events about your organization to a URL you register. The same status code means different things depending on the call that returned it.

**`404` from organization webhook requests (`/v1/organizations/webhooks`).** The feature is off for your organization. Find the first description that matches:

1. HIPAA readiness is enabled. Organization webhooks are unavailable, whether or not the organization can use customer-managed encryption keys.
2. The organization can use customer-managed encryption keys. It has the feature.
3. Anything else, customer-owned storage alone included. Ask your Anthropic account team for access.

**`404` from `GET /v1/user_profiles/{id}`.** The profile was deleted. Handlers for user profile events (which Anthropic doesn't send, as delivery isn't live) make this call with the event's `data.id`, through `client.user_profiles.retrieve()` in Python or `client.userProfiles.retrieve()` in TypeScript. They rely on the profile's current state because events might come late or out of order.

**`400` when filtering the profile list by `enforcement_status[]`.** Inspect `anthropic-beta` for `user-profiles-2026-09-04` or an earlier user profiles beta, and remove it. The same header value also strips `enforcement_status` and `enforcement_actions`, the fields describing restrictions and bans, from responses.

**Feature is on, but a management request is still refused.** Check the credential. An Admin API key can make every endpoint management request. An `org:admin` access token scoped to a workspace other than the default workspace can make none. Other `org:admin` tokens, and personal or service account keys scoped to the organization, can do only what the account's organization role allows.